To show Claude a picture during a Claude Code conversation, choose among three methods. If the image is saved as a file, write its location into the prompt, for example "Analyze this image: /path/to/your/image.png". It can also be dragged into the Claude Code window and dropped there. If it has been copied, paste it into the CLI by pressing `Ctrl+V`, or `Alt+V` when working on Windows or WSL.